**Glossary: terms for the Claude API advisor tool (beta)**

**Advisor tool.** A server-side tool, in beta, that lets one Claude API request use two models. It suits work where a fast, lower-cost model can write most of the output but benefits from a more intelligent model's help with planning.

**Executor.** The faster, cheaper model of the pair. It produces the bulk of the tokens and consults the advisor for strategic guidance in the middle of its generation. The request's top-level `model` selects it.

**Advisor.** The higher-intelligence model that is consulted for planning. The `model` field inside the tool entry selects it. In the fragment below, `claude-haiku-5-5` is the executor and `claude-opus-5-5` is the advisor.

```json
{
  "model": "claude-haiku-5-5",
  "tools": [
    {"type": "advisor_20260301", "name": "advisor", "model": "claude-opus-5-5"}
  ]
}
```

**`max_uses`.** An optional field of the tool entry that caps the number of advisor consultations in one request.

**`max_tokens` (in the tool entry).** An optional field that bounds everything the advisor outputs in a single call, thinking and text together.

**`caching`.** An optional field that switches on caching for the advisor's own prompt. Leaving it out means that prompt is not cached. Once it is present, every advisor call writes a cache entry with the selected TTL.

**TTL.** Time to live, the lifetime given to a cache entry.

**Stable prefix.** The opening part of the advisor's prompt that stays the same from call to call. With `caching` set, later advisor calls in the conversation read it from the cache.